**I've been a developer for years and keep hearing about Lovable. Is it just a website generator, or can it do real apps? And how do you actually work with it?**

It covers both. Lovable's Claude Marketplace listing describes it as a software creation platform for building full-stack apps and websites, so it is not limited to websites alone. You work with it through conversation. You describe what you want to make, and Lovable creates it and then iterates on it with you. The listing casts Lovable in the role of "your technical partner," meaning the work is a back-and-forth in which you supply the description and Lovable builds and revises alongside you.